**Reading the output: did the MCP tunnel token get stored?**

A Claude Enterprise MCP tunnel install that was set up with a wrong ID may need new tokens from the correct tunnel, issued by an Owner. Each storing command reads the token with `read -rs TOKEN`, writes only when the token isn't empty, and has its own sign of success. Replace `mcp-tunnel` with your install name if you use another.

**Docker Compose, connect token.** Run this in the deployment directory:

```bash
(
  sudo -v && printf 'Connect token: ' && read -rs TOKEN; echo
  [ -n "$TOKEN" ] && printf %s "$TOKEN" |
    sudo install -m 0400 -o 65532 -g 65532 /dev/stdin data/connect-token &&
    sudo ls -l data/connect-token
)
```

Expect a listing with the current time and a size greater than zero.

**Helm, connect token.** Record the old name in `tunnel.connectTokenSecret` before you start.

```bash
(
  printf 'Connect token: '; read -rs TOKEN; echo
  [ -n "$TOKEN" ] && printf %s "$TOKEN" |
    kubectl -n mcp-tunnel create secret generic "tunnel-connect-$(date +%Y%m%d%H%M)" \
      --from-file=connect-token=/dev/stdin
)
```

Expect `kubectl` to print the new Secret's name, which starts with `tunnel-connect-`. The step is finished once `tunnel.connectTokenSecret` holds that name.

**Helm, setup token.** This one is for installs where setup created the certificate authority.

```bash
kubectl -n mcp-tunnel delete secret tunnel-setup --ignore-not-found
(
  printf 'Setup token: '; read -rs TOKEN; echo
  [ -n "$TOKEN" ] && printf %s "$TOKEN" |
    kubectl -n mcp-tunnel create secret generic tunnel-setup \
      --from-file=setup-token=/dev/stdin
)
```

Expect the line `secret/tunnel-setup created`.